Slack channels sometimes include guests, and an organization can decide what Claude does in their presence, including having it give no answers. That decision can be made for one channel or for a whole workspace, and either change can cut off Claude's running sessions: in the edited channel, or in the channels inheriting from the edited workspace. The setting is the guest policy, `guest_policy` in the Claude Tag API (a Claude Enterprise-only beta), and `{"type": "restrict"}` is the value that keeps Claude from answering.